# Design note: where credentials live in Claude Tag

**Whose access is in play.** Claude Tag, Claude's presence in Slack, treats channels and group direct messages (DMs) as a shared surface where it acts through its own service accounts. One-to-one DMs are personal. Two cases cross that line: work that a member's own connectors do for that member's request in a channel or group DM runs with the member's permissions and under their name, and a one-to-one DM from a person with no connected Claude account runs as Claude Tag.

**Where a channel task runs.** Every channel task gets an isolated sandbox, one per thread, and that sandbox holds no keys.

**How an outside call is authenticated.** In an Anthropic-hosted environment, a request to an outside system follows this path:

1. The request leaves the sandbox.
2. It crosses Agent Proxy, the network boundary, which checks it against the organization's rules.
3. Agent Proxy attaches the matching credential at that point. Neither the model nor the sandbox is handed the key.

**What happens without a match.** A request needs to match a connection rule, a domain entry or an environment setting. One that matches none of the three is blocked. HTTP and HTTPS are the only protocols that cross the boundary.

**Reachability is separate from credentials.** A domain entry lets a host through with no credential attached. The widest form is allow-all egress: a domain entry of `*` with its ports listed. It opens every host on those ports, limited to the methods the entry allows, and it adds no credential to the requests it passes.